A retired teacher received a compiled GPLv3 program on a disc, together with a printed promise that its code is available on request. She would like to give her neighbor one copy for free.

Section 6(c) of GPLv3 covers her case. It allows conveying individual copies of object code (the non-source form of a work) along with a copy of the written offer to provide the Corresponding Source, which is the source code needed to generate, install, run and modify it. She hands over the program and a copy of the offer.

The alternative is narrow. It is allowed only occasionally and noncommercially, and only if she received the object code with such an offer in accord with subsection 6(b). A shop selling copies could not rely on it. The anthropics/skills repository reproduces GPLv3 in `THIRD_PARTY_NOTICES.md` as the license for FFmpeg 7.0.2.